**Size limits for a declared MCP App icon**

The size requirement for an icon that an MCP server declares for Claude's MCP Apps has three parts. The image should measure 64 to 128 px and stay under 10 KB. Only one inline icon should be declared in `serverInfo`. And the entire `serverInfo` object, icons included, can take about 16,000 characters of JSON. Going beyond that budget costs more than the icon, since Claude drops the whole object.